**Get Claude Code Usage Report (Claude API)**

Get Claude Code Usage Report is a Claude API endpoint, listed among the beta organization endpoints, that is called with a GET request:

```
GET /v1/organizations/usage_report/claude_code
```

It retrieves usage metrics for an organization's Claude Code users, aggregated by day. The endpoint exists so that organizations can analyze developer productivity and build custom dashboards on top of the returned data. The response is a `BetaClaudeCodeUsageReport` object whose `data` array holds the usage records for the requested date.